**Stopping a monitor in Claude Code**

A monitor is a background watch run by Claude Code's Monitor tool. You can stop one by asking Claude to cancel it or by ending the session. Monitors started by a subagent, which is an agent with its own context window that handles a task, are tied to that subagent. When you stop the subagent, for example from `/tasks`, its monitors stop with it.